The distinction between an asserted negative and a missing answer is something to verify in the grader of any Claude API eval built on detection, classification or retrieval tasks, since "none" can be the right answer in those tasks. The grader is the component that scores each response. A response saying "no vulnerabilities found" counts as an answer, because the model has made a claim. A response that is empty, crashed, truncated or unparseable makes no claim, and the grader has to recognize it as a failure to answer.